A newly hired AI governance lawyer is tempted to paste every AI-related law he has heard of into his company's setup file, reasoning that a longer list is safer.

The practice profile template in Anthropic's `ai-governance-legal` plugin, from the claude-for-legal repository, asks for the opposite. Its **Regulatory footprint** field, filled in by the cold-start-interview skill, says "Only list what actually applies" and offers as possibilities the EU AI Act, Colorado, BIPA, sector-specific rules, or contractual requirements only. The interview aims to learn which regulations actually apply, and the other skills read this file.

Two neighboring fields in the Company profile section complete the picture. **Open regulatory matters** is either "none" or a list. **External commitments** covers voluntary commitments, public AI principles and transparency reports, or none if the company has made no such statements.